Juno's front end started in Claude Design. There, the team behind the chronic illness health assistant wrote a spec file, `design.md`, covering fonts, structure and colors, and Claude follows it when generating new Juno screens. In practice the team lets Claude draft ten layouts, picks one, and refines it by hand. CEO Marshall Gould described this as giving Claude "some free rein to experiment with what would be good UX and UI" before the founders apply their own taste.